A backend developer exports per-person Claude plugin usage into a warehouse and notices that the table always holds exactly 100 rows, although the company is far larger than that.

He is reading only the first page. The Claude API endpoint `GET /v1/organizations/analytics/plugins` (API key scope `read:analytics`) paginates its results. The `limit` parameter sets results per page, from 1 to 1000, and defaults to 100. The `page` parameter takes a cursor from a previous response's `next_page` field.

```
GET /v1/organizations/analytics/plugins?date=2026-03-18&group_by[]=user_id&limit=1000
GET /v1/organizations/analytics/plugins?date=2026-03-18&group_by[]=user_id&limit=1000&page={next_page}
```

Raising `limit` to 1000 cuts the number of calls, but a result set larger than that still needs `page`. The cursor is opaque, so his code should pass it back unchanged and never treat it as a page number.